The Models API can tell an application whether a given Claude model accepts on-demand compaction, the beta feature in which a request with `"compaction": {"type": "summarize"}` returns a conversation summary in place of a reply. Send the Models API call with the `compact-2026-09-04` beta header, then look at the model's `capabilities.compaction`. The C# and Go SDKs spell the field `Capabilities.Compaction`. The check matters because model support is a requirement of every compaction request.